Turning a single identifier into a full contact dossier takes five stages in a fixed order: parse the input, enrich the person, enrich their company, present the contact card, and offer next actions. The person is looked up before the company, and the card is shown before any follow-up is proposed. This is the workflow of enrich-lead, a skill in the partner-built Apollo plugin, run with the command `/apollo:enrich-lead`.